Long inputs may rule out any Claude model whose context window falls below 200,000 tokens. The Claude Models API gives each model's context window as `max_input_tokens`, so Python code using the Anthropic SDK can apply the cutoff while iterating the list:

```python
large = [m for m in client.models.list()
         if (m.max_input_tokens or 0) >= 200_000]
```

To require adaptive thinking as well, add the condition `m.capabilities and m.capabilities.thinking.types.adaptive.supported`, whose first half skips models with `capabilities` set to `None`.